**Naming the tracer provider for a particular Claude API client in Java**

When one Anthropic Java SDK client should use an OpenTelemetry tracer provider that the application picks explicitly, the provider travels through the client's tracing options. Assuming `tracerProvider` has already been built, the code creates the options and supplies them while constructing the client:

```java
var envOptions = OpenTelemetryOptions.fromEnv();
var client = AnthropicOkHttpClient.builder()
    .fromEnv()
    .openTelemetry(envOptions.toBuilder()
        .tracerProvider(tracerProvider)
        .build())
    .build();
```

The setter that makes the choice is `tracerProvider(...)` on the `OpenTelemetryOptions` builder.